`max_uses_exceeded` signals that a turn has hit the `max_uses` cap on the definition of the Claude API's advisor tool (beta), the tool through which an executor model consults an advisor model. The code appears as the `error_code` of an `advisor_tool_result_error`. Each additional advisor call in that turn returns the same code, and the executor proceeds without more advice. A turn can span several requests, and calls from its earlier requests count. One exception applies: when a turn is resumed with a resumption token from Resumable Messages (beta), `max_uses` applies per request.